**Q: Our custom skills live in a repo's `.claude/skills/` folder. After moving to Claude Tag in Slack, when does Claude use them, and can I make them available everywhere?**

Skills in a repository's `.claude/skills/` folder apply only in Slack threads that have that repository. Two things are required. Add the repository to a Claude Tag bundle that applies to the channel, and have users name the repository in the first message of the thread. Bundles apply only where the New version (Claude Tag) answers, so the channel can't be on Legacy, the earlier Claude in Slack.

For wider reach, use a different route. Adding skills through a skills repository gives them to every channel in a workspace or in all of Slack.